A freelance event planner has built up months of material in Claude: old conversations with venue ideas, unfinished bigger jobs, and a setup she arranged for each client. She hears that two parts of the app are merging and worries that she will lose her work or have to rebuild it and hunt for a setting.

The change is the unification of Claude Cowork and chat, which makes everything Cowork does available from any conversation. According to Anthropic's changelog, five things carry over: chats, Cowork tasks, projects, connectors, and skills. Anthropic also states that "there's nothing to turn on," so the planner has no switch to find or enable. Anthropic said Pro, Max, and Ultra plans receive the change first, followed by Team and Free plans.